# Worked example: reading who made a Security posture attestation

An administrator of a Claude Enterprise organization is running a security audit. She wants an Enterprise Admin API key that reads Security posture, a record available through the Compliance API, along with the identity of whoever made each attestation. Two selections of scopes (permissions on the key) provide that identity, in cases where the endpoint returns it for the organization.

**Option A: the audit scope**

```
read:org_audit
```

This scope is built for security audits and can't write anything. It opens every read endpoint of the Compliance API and of Admin API user management, each Plugins API `GET` endpoint, each Connectors API `GET` endpoint (beta), and the IP allowlist read endpoint (beta).

**Option B: two Compliance API scopes**

```
read:compliance_user_data
read:compliance_org_data
```

Both have to be present. `read:compliance_org_data` reads Security posture, and the attestation's author becomes readable when `read:compliance_user_data` is on the key as well. Compliance API scopes work only while the Compliance API is on.

**Comparing the two**

Neither option keeps the key away from member content. With the Compliance API enabled, `read:org_audit` reads the chats, files, projects, artifacts, and session transcripts of members. `read:compliance_user_data` reads those records too.

If the audit also has to inspect the IP allowlist, option A already includes that read. Who the administrator is matters as well. An organization owner can select Compliance API scopes on a key for her own organization, so option B is open to her, while option A has to come from the primary owner.